Nadia's company reaches Claude through Claude Platform on AWS, and her shell holds AWS access keys and a session token. She found a command for creating an agent credential store that uses `api.anthropic.com` and a bearer key, which doesn't match her setup.

On Claude Platform on AWS, Create a Vault (Managed Agents beta; a vault stores credentials agents use during sessions) goes to a regional host and is signed with curl's `--aws-sigv4` and `--user` options. The session token and the workspace ID travel as headers:

```bash
curl https://aws-external-anthropic.$AWS_REGION.api.aws/v1/vaults \
    -H 'Content-Type: application/json' \
    -H 'anthropic-version: 2026-10-21' \
    -H 'anthropic-beta: managed-agents-2026-04-01' \
    --aws-sigv4 "aws:amz:$AWS_REGION:aws-external-anthropic" \
    --user "$AWS_ACCESS_KEY_ID:$AWS_SECRET_ACCESS_KEY" \
    -H "x-amz-security-token: $AWS_SESSION_TOKEN" \
    -H "anthropic-workspace-id: $ANTHROPIC_AWS_WORKSPACE_ID" \
    -d '{
          "display_name": "Example vault",
          "metadata": {
            "environment": "production"
          }
        }'
```

Nadia sets `AWS_REGION`, which appears in both the URL and the signing string, plus `ANTHROPIC_AWS_WORKSPACE_ID`.